The summary slide for a Claude-powered medical-billing code suggester says "Prompt A = Prompt B." A reviewer asks the developer whether the two versions really behave identically, or whether the slide hides something.

"Tied" is always relative to a metric. In one measured ablation of two Claude prompt variants, the pair tied exactly on the held quality gate, the quality measure fixed for the decision. Meanwhile the partial-credit diagnostic, a score that awards credit for partly right answers, still moved. Equal on one measure did not mean equal on all of them.

The developer should rewrite the slide to name the metric on which the variants tied and list any diagnostic that shifted. The supportable conclusion is narrow: the difference between the prompts did not matter on that gate, at the scale the test could detect.